Finance has asked Rui for a monthly cost estimate before approving a feature that summarizes customer calls for a solar-panel installer. He knows roughly how much text goes into each Claude API request and how much comes back, but the rates in his notes are a year old.

The Claude Platform Pricing page gives current pricing per million tokens, for input and for output. Tokens are the units in which request and response text is counted: input is what Rui sends, such as the call transcript, and output is what Claude writes, such as the summary. He can apply each rate to his monthly volume and add the two results. The page lives at `https://platform.claude.com/docs/en/about-claude/pricing.md` and comes back as Markdown when fetched:

```bash
curl https://platform.claude.com/docs/en/about-claude/pricing.md
```